Zero data retention (ZDR) is listed as "Not eligible" for Claude Managed Agents, a beta product on the Claude API and Claude Platform on AWS. Webhooks, its notifications of major events, fall under the same status. There is a single exception, which is self-hosted Managed Agents under Legacy ZDR. Sessions, the long-running interactions with an agent, are stateful resources whose transcripts persist until the developer deletes them.